Before Claude can be connected to internal MCP servers, an organization gathers several things. It needs somewhere to deploy, meaning either a VM running Docker and Docker Compose or a Kubernetes cluster where Helm is used. It needs at least one MCP server on its private network that is reachable from Anthropic's MCP Gateway component, outbound connectivity, and an Anthropic API token for the Tunnels API. That list is the full set of prerequisites for MCP Tunnels, which is in private beta.